A controller at a crypto treasury firm downloads a different spreadsheet from her blockchain accounting system every week and wants each one reviewed the same way each time, with the checks that suit that kind of report. The TRES Finance plugin for Claude Code, which covers blockchain accounting workflows, ledger management and transaction analysis, has a skill for this: `tres-report-analyzer`, which analyzes TRES report XLSX exports. The skill carries a reference file, `references/analysis-playbook.md`, titled the Report Analysis Playbook. It gives a detailed analysis checklist for each TRES Finance report type and tells Claude to follow the checklist for the report type it has identified. A Ledger Reconciliation export is therefore examined with the Ledger Reconciliation checklist, and an Asset Roll Forward export with the Asset Roll Forward checklist.